Funds should never leave an account through an agent's tool call unless a human has said yes to that specific call. On Claude Managed Agents (beta), the rule applies equally to a transfer tool, a withdrawal tool, a payment tool and a payout tool. Your application carries part of the duty when it executes the tool itself as a custom tool: it must not act on a call that nobody has approved yet. The setting to choose is the tool's permission policy, and the value is `always_ask`, never `always_allow` or `auto`.